The `--profile` flag and the `ANTHROPIC_PROFILE` environment variable each select a named profile (a saved Claude API login) for a one-off command of the Anthropic CLI, `ant`. Used as shown here, neither switches the default profile, which is what `ant profile activate <name>` does. Both lines list models under the chosen profile:

```sh
ant --profile <name> models list
ANTHROPIC_PROFILE=<name> ant models list
```